**Q: New to Claude Code plugins. Several of mine stopped loading, and I see "Marketplace team-tools is added but ignored." What happened, and where do I find details?**

A marketplace is a catalog that Claude Code installs plugins from, and yours still has an entry in `~/.claude/plugins/known_marketplaces.json`. Claude Code runs checks every time it reads that file, and this entry failed one. As a result, the marketplace and the plugins installed from it stop loading.

You can see the details in two places:

* In your shell, `claude plugin list` reports each affected plugin with a line naming the reason and the fix.
* In a session, the **Errors** tab of `/plugin` shows the reason, with the fix on the line under it.

Versions before v2.1.286 put the reason only in the debug log.